**Q: My type checker rejects the `multiagent_20261001` block on our older Anthropic SDK. Can I just cast it or add an ignore comment?**

Don't. Casting the block or the `workflow_run.*` events, or silencing the type checker, is the wrong way to make an older SDK accept dynamic workflows, the Claude Managed Agents (beta) feature that lets an agent start runs of many agents.

You have two proper options. The first is to upgrade to the SDK release that adds dynamic workflows, which includes `BetaManagedAgentsMultiagent20261001Params` in Python and TypeScript along with the event types. In Python that means 1.13.0 or later. The second applies when you can't upgrade, or when no release has the types yet: build the request with cURL or the `ant` tool, and leave a note in the project to upgrade the SDK later.